**Invited at one address, signed up with another**

Someone who receives an invitation to a Claude artifact at one email address but uses Claude under a different one can generally accept with that existing account. What they do need is a Claude account of some kind, since accepting isn't possible without one. The sender has no way to learn from Claude whether the recipient is already signed up. These rules belong to email invitations, in beta on Pro, Max, Ultra, Team and Enterprise.